**How to Set Up Local Data Writes for Claude for Healthcare**

These steps prepare Anthropic's Claude for Healthcare plugin (GitHub repository anthropics/healthcare) to save local data, following its conventions file, `plugins/healthcare/CLAUDE.md`. The plugin is experimental and, according to its README, should not drive patient-care or coverage decisions without qualified human review.

**1. Install the plugin.**

```
/plugin marketplace add anthropics/healthcare
/plugin install healthcare@healthcare
```

**2. Know the target directory.** The plugin's skills and its bundled MCP servers save local data under `~/.claude/data/healthcare/<component-name>/`. The shared parent is `~/.claude/data/healthcare`, and each component gets a folder of its own beneath it.

**3. Allow writes to that parent.** Open `~/.claude/settings.json` and add `~/.claude/data/healthcare` to the setting `sandbox.filesystem.allowWrite`. The user makes this change a single time. Subagents and Workflow workers inherit the setting, so they do not need entries of their own.

**4. Optionally, move the parent directory.** Setting the environment variable `$CLAUDE_HEALTHCARE_DATA` replaces `~/.claude/data/healthcare` with a directory of the user's choosing. The variable names only the parent. Every component still appends its own name, so the value should be the shared directory rather than one component's folder. The resulting layout compares with the default like this:

```
default:    ~/.claude/data/healthcare/<component-name>/
overridden: $CLAUDE_HEALTHCARE_DATA/<component-name>/
```

Step 3 concerns permission to write and step 4 concerns location. The first is an entry in `~/.claude/settings.json`, and the second is an environment variable.